**An editable set of unsafe categories for Claude moderation**

The unsafe categories in Anthropic's Claude moderation example number twelve: Child Exploitation, Conspiracy Theories, Hate, Indiscriminate Weapons, Intellectual Property, Non-Violent Crimes, Privacy, Self-Harm, Sex Crimes, Sexual Content, Specialized Advice and Violent Crimes. Each one labels a kind of content considered unsafe. The set is not fixed and can be customized to an application's needs. A website that wants to prevent minors from creating content could add "Underage Posting".